**Token permissions are right and `mcp__gitlab` is in `--allowedTools`, yet my Claude Code job in GitLab still won't comment on the merge request. What's left to check?**

Context is the remaining item. A Claude Code job in GitLab CI/CD, which is still in beta, should either run in the context of the merge request or be handed enough context through the `AI_FLOW_*` variables. Confirm that one of those two conditions holds for your job. Take particular care if the job does not start from a merge request event, for instance a manual run. One member of that variable family is `AI_FLOW_INPUT`, which can feed the task into the prompt with a fallback:

```bash
claude -p "Task: ${AI_FLOW_INPUT:-'Review and update code as requested'}"
```